**Pilot plan: trying file checks in shadow mode**

*Goal.* Extend our Inference hooks setup (Claude Enterprise) so that the AI security server also judges uploads. With file checks on, Anthropic sends the server a file frame and expects an allow or deny verdict.

*Step 1: deploy file rules first.* Our server answers allow whenever a frame's top-level `type` is unrecognized. That is the right fallback for a new event type, which still needs a verdict: an error status would be a webhook failure, and sustained failures trip the circuit breaker that stops enforcement. The consequence is that all files are allowed until the server has file frame rules. The Owner turns on **Check files** only after those rules are live.

*Step 2: confirm the fallbacks for unfamiliar values.*

| Unrecognized value | Handle as |
| --- | --- |
| `type` of a `sensitivity_labels` object | `not_checked` |
| `type` of a `content` object | `not_sent` |
| `reason` | `null` |
| `source.client` | `null` |

*Step 3: tell pilot members about waiting.* Shadow mode doesn't remove the delay. Each checked upload waits for its verdict there just as under enforcement. The same is true of a response that produces a tool call frame while **Validate tool calls** is on.

*Step 4: measure against the right clock.* File frames follow **File verdict timeout (ms)** instead of the timeout for prompts and tool calls. It accepts 1 to 10,000ms and starts at 10,000ms, the top of its range. Sending the frame uses up that time, so the pilot includes large uploads over our slowest link to see whether they time out.